**Halfway through planning the standard EFS setup on Agent Platform, I learned the goal is for our customers to get EFS through our product. Keep going?**

Switch procedures. A business that offers Enterprise Frontier Safeguards (EFS) to its own customers on Google Cloud follows the Google Cloud setup steps for platforms. Those steps take the place of the regular EFS setup for Google Cloud's Agent Platform, so the standard path that you were planning isn't the one for this goal. The deciding question is who receives EFS, which is in beta: an organization using it for itself follows the regular setup, starting with its Anthropic account team, and an organization offering it to customers uses the steps for platforms.